**Deploying an edited setting to a Helm install**

Staff at a furniture retailer check warehouse stock from Claude through an MCP tunnel in Claude Enterprise, installed on Kubernetes with Helm. A developer needs to put a configuration edit live and is unsure which chart to name in the command.

She makes the edit in `values.yaml`, then runs `helm upgrade` with the chart version and digest that were recorded for the install. The complete values file goes in with `-f`:

```bash
helm upgrade mcp-tunnel \
  oci://us-docker.pkg.dev/anthropic-public-registry/charts/tunnel:<chart-version>@<chart-digest> \
  -n mcp-tunnel \
  -f values.yaml
```

The recorded values replace `<chart-version>` and `<chart-digest>`. The name `mcp-tunnel` is the default, and an install with another install name uses its own. The change is complete when no old pod is left and each new pod is Ready, meaning connected to Anthropic.